**I assumed PlaceCall only simulates a call or looks the answer up online. Does it actually ring the business, and what do I see afterwards?**

It actually rings the business. PlaceCall, a plugin in the Claude marketplace, places real outbound phone calls to US businesses on your behalf. What comes back is a structured result with three parts. The first tells you whether the task was completed. The second reports what the business said. The third is a transcript of the call. If you asked for a table, for instance, the result would show whether the booking went through, and you could read the transcript to see how the conversation went.